Before approving a design, Ingrid, an architect on a research-tools team, wants to know in what order her server will receive the pieces of a tool call that saves paper summaries. The tool expects this structure:

```json
{
  "abstract": "This paper presents a novel...",
  "meta": {
    "word_count": 847,
    "review": "This paper introduces QuanNet..."
  }
}
```

The answer lies in the Anthropic API's default tool streaming, which does not forward each chunk the moment Claude generates it. The API buffers chunks until a top-level key-value pair is complete. It waits for the entire `abstract` value, validates that pair against the tool's schema, and sends all buffered chunks for `abstract` at once. It then repeats the process for the `meta` object.

Ingrid can therefore plan for one group of chunks per top-level key. This holds unless fine-grained tool calling is enabled on the tool, which disables the API-side validation.